**How do I downgrade a repo from write to read-only in a Claude Tag Bundle?**

Send both lists in one call to Update Bundle Repositories, with the repository removed from the write list and added to the read-only list. In the beta Claude Tag API, moving a repository from one list to the other requires both:

```
POST /v1/organizations/claude_tag/bundles/{bundle_id}/repositories
```

The endpoint replaces the lists of GitHub repositories that the Bundle grants Claude write access or read-only access to. A list you leave out is unchanged, and null or an empty list clears it. Any entry that a list does not already hold must be available to the organization.